# Worked example: tracing a delegated Claude Enterprise setup step

Steps of the Claude Enterprise admin setup checklist can be delegated to teammates, and the Compliance API activity feed (`GET /v1/compliance/activities`) records each handoff. Suppose an admin wants to know who currently holds the `verify_domain` step. The feed contains three relevant activities, arranged here oldest first, with illustrative values and with `actor`, `id` and timestamps left out.

```json
[
  {
    "type": "admin_setup_checklist_step_delegated",
    "step": "verify_domain",
    "delegate_email": "dana@example.com"
  },
  {
    "type": "admin_setup_checklist_step_delegated",
    "step": "verify_domain",
    "delegate_user_id": "user_..."
  },
  {
    "type": "admin_setup_checklist_step_delegation_cancelled",
    "step": "verify_domain"
  }
]
```

In the first record the step went to an email address. The presence of `delegate_email` shows that this person was not yet an organization member, because the field appears only in that case. There is no `delegate_user_id`, since that field is absent when the step goes to an address that has not joined the organization.

The second record delegates the same step to an existing member, identified by the tagged ID in `delegate_user_id`. Delegating a step replaces any earlier delegation of it, so from this point the member holds `verify_domain` and the email address does not.

The third record has the type `admin_setup_checklist_step_delegation_cancelled`, which means the delegation of the step named in `step` was cancelled. After it, the history shows no standing delegation for `verify_domain`.

The same reading works for other steps, such as `enable_sso`: group both activity types by `step`, order them by `created_at`, and take the latest record.